**Pruning content an agent no longer needs**

A long-running agent on the Claude API collects material that was only a means to an end, such as a large tool result already mined for its answer or reasoning that led to an earlier tool call. To drop that material, use context editing, available under the beta `context-management-2025-06-27`. Old tool results are handled by its `clear_tool_uses` edit, and earlier thinking blocks by its `clear_thinking` edit. Keep clears infrequent, because the prompt cache is invalidated from wherever an edit lands.